The Artifact tool's schema in Claude Code v2.1.265 through v2.1.267 carried, in a gradual rollout, a regular expression with `\p{...}` Unicode character classes. The Anthropic API accepts it. An LLM gateway or upstream that checks each tool schema's `pattern` with its own regex engine rejects the whole request, producing `400` errors on every request in the gateway's own words. Updating to v2.1.268 or later fixes this because those versions don't send the expression. On an affected version, turning artifacts off removes the tool and its schema from requests.